During an internal hack day, a company that makes climbing-gym membership software puts a leaderboard on the office wall showing commits made with Claude Code. One participant commits, refreshes the screen a few minutes later, sees no change and files a bug against the leaderboard.

The leaderboard may be working correctly. It reads from the Claude Code Analytics API, the Admin API endpoint `/v1/organizations/usage_report/claude_code`, and those metrics become available with up to a 1-hour delay. The delay exists for consistency.

A commit from five minutes ago can therefore be missing from the response for today's `starting_at` date. The leaderboard's maintainer can label the display as running up to an hour behind, and should wait at least an hour after the hack day ends before pulling the figures that decide the winner.